A localization coordinator receives interface text from the design team and usually gets only the final strings, with no reasoning and no notes for her translators. A colleague has started using `/ux-copy` from Anthropic's Design plugin, and she asks what its output contains.

The ux-copy skill's template opens with the heading `## UX Copy: [Context]` and has four sections. Recommended Copy gives the element and its text. Alternatives is a table of three options:

```markdown
| Option | Copy | Tone | Best For |
|---|---|---|---|
| A | [Copy] | [Tone] | [When to use] |
| B | [Copy] | [Tone] | [When to use] |
| C | [Copy] | [Tone] | [When to use] |
```

Rationale explains why the copy works in terms of user context, clarity and action-orientation. Localization Notes, the part that she needs most, tells translators about idioms to avoid, character expansion and cultural context.